A person who wants to revisit an earlier video call can return to it afterward and put questions to Claude about it, for meetings that the person took part in. For an upcoming call, the calendar in claude.ai is where Claude can be added. Both options come with Claude Meetings, Anthropic's beta for bringing Claude into calls as a participant.